**Work endpoints (Claude API, beta Environments)**

The Work endpoints belong to the beta Environments part of the Claude API reference. They manage the work items held in an environment, and every one of them sits under a shared base path:

```
/v1/environments/{environment_id}/work
```

Eight operations make up the group: Get Work Item, Poll for Work, Acknowledge Work, Record Heartbeat, Stop Work, List Work Items, Update Work Item and Get Queue Statistics. The `{environment_id}` segment identifies the environment whose work items a call concerns.